Outside of development, the links that a Model Context Protocol (MCP) server asks users to open are expected to be secure ones, such as `https://mcp.example.com/connect?...`. This expectation belongs to the safe URL handling rules that the MCP 2026-07-28 specification sets for servers using elicitation, the feature for requesting user input via the client. It is phrased at the SHOULD level and covers non-development environments only: there, the URLs should use HTTPS.